At a recruiting software company, the on-call board still shows flagged cases as open after the team answered them. The sync job asks Anthropic only for cases created since its last run.

With the Safety Cases API (beta, part of the Compliance API on Claude Platform), polling should filter on `updated_at`, not `created_at`. A `created_at` filter misses any Safety Case that closes, or gets a Safety Notice (a message from Anthropic), after the job first read it. Such a filter can even miss a new Safety Case.

The job should store the largest `updated_at` it has read and send it as `updated_at[gte]`. In Python:

```python
client = anthropic.Anthropic(api_key=os.environ["ANTHROPIC_ADMIN_KEY"])

cases = client.beta.compliance.review.cases.list(
    updated_at_gte="2026-11-23T18:15:34Z",
    order_by="updated_at",
    order="asc",
    limit=100,
)
```

This list includes Safety Cases that opened, closed, or got a Safety Notice since that time.